A product manager at a language school has to break a new project into tickets: teachers and learners should meet over Zoom inside the school's Android app. He does not know which work should come first and which can wait.

The Meeting SDK Android Guide, in the partner-built Zoom plugin for Claude (GitHub repository anthropics/knowledge-work-plugins), recommends a five-step order for integrating the Zoom Meeting SDK (software development kit) on Android:

1. Initialize and authenticate the SDK.
2. Get a first successful join in the default UI (user interface).
3. Add feature flags/settings and error handling.
4. Move to custom UI only for required UX (user experience) control.
5. Add observability for meeting status and SDK callback failures.

He can order his tickets the same way. The fourth step is conditional, so it becomes a ticket only if the school requires that control.